Each invocation of a conversational or Outcome agent on Claude Managed Agents should end up with a watchable session and a stream that was open before the kickoff went out. Watching happens in Console at `https://platform.claude.com/workspaces/default/agents/sessions/{session.id}`, where `default` gives way to the user's workspace slug. The `session.id` comes from a session built out of the agent and environment IDs that setup stored in config or env. In Python, the call that produces it is:

```python
sessions.create(agent=AGENT_ID, environment_id=ENV_ID,
                async_tools={"type": "enabled"},
                resources=[...], vault_ids=[...])
```